The `/claude-for-msft-365-install:bootstrap` command tells Claude to treat user lookup as the customer's business logic when it scaffolds a bootstrap handler, the endpoint that returns per-user config to the Claude for Office add-in. Claude is to leave a clear marker where the real work goes:

```
// TODO: look up config for oid
```

Here `oid` is the user's stable object ID from the Entra token. The command instructs Claude not to guess, and to ask what the customer's source of truth is: DynamoDB, Postgres, a YAML file or whatever they have.